When a teammate opens a shared Claude artifact that shows live information, the data arrives through the teammate's own connections and not through those of the person who built it. Copied data behaves differently: whatever Claude copied in from the builder's tools can be seen by everyone able to open the artifact, which is a reason to review it before sharing. These rules cover connected tools such as Google Calendar, Slack and Asana, which an artifact can both read and change on a paid plan.